**`; the version loaded before is unloaded`**

This suffix can end the reason in a Claude Code `hooks module did not load:` line, the message written when a mod's hooks module can't be loaded. It tells you that no version of the mod is running now. Fix the error the reason names, then run `/reload-plugins` in the session to load the mod again. For a mod you installed but didn't write, ask its author to fix the error.